A trainer at a clothing retailer projects a checkout-math demo for new cashiers. The audience must be able to tell where Claude's working stops and the customer-facing answer begins, and typing dividers in by hand isn't possible on live output.

With the Claude API's Python SDK, a streamed request to `claude-opus-5-6` with `thinking={"type": "adaptive", "display": "summarized"}` emits a `content_block_start` event when each block begins. Printing the block's type there creates the dividers:

```python
case "content_block_start":
    print(f"\n[{event.content_block.type}]")
```

If the loop also prints `thinking_delta` and `text_delta` content, the screen shows `[thinking]` and the summary of Claude's reasoning, then `[text]` and the answer. For a $120 jacket at 25% off with a $15 coupon and 8% tax, the output has this shape, with an illustrative summary:

```text
[thinking]
Compare both orders. Discount first gives $75.00, and coupon first gives $78.75. Add 8% tax to the lower one.
[text]
**Apply the 25% discount first, then the $15 coupon.** You'll pay **$81.00**. ...
```

When Claude skips thinking, `[text]` is the first label.